Devon is an operations lead at a young robotics firm that is still getting set up with Gusto. He wants to know whether Claude has any actions for the business as a whole, such as its setup progress and its teams, beyond individual workers.

The Gusto plugin in the Claude marketplace, which connects Claude to a Gusto account, includes five tools about the company and its onboarding:

- `create_company`
- `get_company`
- `get_departments`
- `get_company_onboarding_status`
- `get_company_onboarding_package`

Devon's question about setup progress lines up with the two onboarding tools, `get_company_onboarding_status` and `get_company_onboarding_package`. His question about teams lines up with `get_departments`, and `get_company` is named for the company itself. Among these five, `create_company` is the only one whose name starts with "create"; the other four start with `get_`.